**Q: My manager wants a scorecard for comparing embedding providers by Friday. Which rows belong on it?**

Anthropic doesn't offer its own embedding model, so a Claude Platform project has to pick a provider. Three factors make good rows:

- **Dataset size and domain specificity.** Check how large the model's training dataset is and how relevant it is to the domain you want to embed. Larger or more domain-specific data generally produces better in-domain embeddings.
- **Inference performance.** Look at embedding lookup speed and end-to-end latency. This is particularly important for large-scale production deployments.
- **Customization.** Ask about continued training on private data or specializing a model for a very specific domain. Either can improve performance on unique vocabularies.

How you weight each row depends on your own needs and preferences.